An effort-only system message in the Claude Messages API has `role: "system"`, empty `content`, and sets just `output_config.effort` (per-message effort, in beta). It can follow any turn, though it goes after everything already sent. Consecutive `system` messages are judged together. Next to one that carries content, it must obey the content rule: follow a `user` turn or an `assistant` turn ending in a server tool result, then end `messages` or precede an `assistant` turn.